Workload Identity Federation and API keys are among the authentication options for the Anthropic PHP SDK when it calls the Claude API. API keys carry one condition that depends on their type and scope. With a personal or service account key that is scoped to the organization, the request has to include the workspace ID, sent in the `anthropic-workspace-id` request header.